**23 seconds or 25?**

Subtracting a response date of 14:38:02 GMT from a reset of `2026-04-21T14:38:25Z` yields 23 seconds, but the same Claude Compliance API 429 tells the client to wait 25. The two extra seconds reflect a small safety margin that the API might add on top of the moment given in `anthropic-ratelimit-requests-reset`, an RFC 3339 timestamp. Retry code therefore needs no date arithmetic. It should take the plain number of seconds from the header meant for this purpose, `retry-after`.